**My understanding is that PlaceCall is US-only, and that even within the US a handful of states are off limits. Have I got that right?**

You have. PlaceCall, the Claude marketplace plugin that places AI phone calls to businesses, calls US phone numbers only. Within the United States, numbers in five states are excluded: Indiana, Louisiana, Minnesota, Montana and Nebraska. A restaurant with a Minnesota number is therefore out of reach for PlaceCall, and so is any business whose number is outside the US. Before planning a call, check that the number is a US one and doesn't belong to one of those five states.